Up to 48 hours can pass before a DNS change takes effect, and that delay can hold up the launch of a Sign in with Claude app (beta). Publishing the OAuth app may require a TXT record in your domain's DNS as evidence that you control the domain. In the publishing dialog box, you click **Check** after adding the record and **Continue** when the Claude Console shows **Proven**. To start well before the app needs to be live, fetch the record from the checklist on the app's page, at the step named **Prove your domain**.